**Adding a worker to a team that already pins a geography**

A developer has a coordinator and two specialists in Claude Managed Agents (beta), all pinned to the same inference geography, and wants to list a third specialist in the roster of agents the coordinator delegates to. The newcomer has to be pinned to that same value. Leaving it unpinned is not allowed, because the only alternative to matching pins is no pins at all, on the coordinator or on any member. The field to compare on each agent is `model.inference_geo`, and a mismatch is rejected with a 400.